The `memory_store.deleted` webhook event in Claude Managed Agents (beta) stands in for everything that a store deletion removes. Deletion cascades from the store to its memories and their memory versions, and none of those produce an event of their own. Webhook handlers normally fetch the resource named in the event with a `GET` call, but here the store is gone and no object remains to fetch. Treat the event itself as final.